A customer-facing account manager at a travel-software firm often has five outside meetings a day and walks into some of them without remembering the last exchange. He would like a summary waiting for him each morning without having to request it.

Anthropic's Claude for sales page describes a daily brief produced by a scheduled Claude task. The task reads the seller's calendar, finds each external meeting, and sends a brief to Slack.

The brief holds five things: attendee bios, the seller's last email threads, open opportunities in HubSpot, recent company news, and three talking points. Because the task is scheduled, it arrives every morning. The account manager can open Slack and see who is attending, what was last written, and which deals are open before the first meeting begins.